`Anthropic::BaseModel` is the parent class for a tool's typed input schema in the Claude API's Ruby SDK, used with the beta tool runner that runs tools when Claude calls them. Each field is declared with `required` or `optional`, followed by a symbol name, a type and a `doc:` description. `Anthropic::InputSchema::EnumOf[...]` serves as the type for a field with a fixed list of values.

```ruby
class GetWeatherInput < Anthropic::BaseModel
  required :location, String, doc: "The city and state, e.g. San Francisco, CA"
  optional :unit, Anthropic::InputSchema::EnumOf["celsius", "fahrenheit"],
           doc: "Temperature unit"
end
```